A deploy script at a vinyl-record shop creates the scheduled restock-suggestion job and prints "done". The developer wants the log to say something useful, and she has begun adding a cron-parsing library to work out when the job will first run.

The platform already returns that answer. When a deployment (a scheduled agent job in Claude Managed Agents, beta) is created, the response includes three helpful fields. `schedule.upcoming_runs_at` gives the next fire times, `status` gives the deployment's status, and `paused_reason` sits alongside it.

After calling `client.beta.deployments.create` in Python or TypeScript with a schedule such as this one, her script can log those three fields from the response:

```json
"schedule": {
  "type": "cron",
  "expression": "0 20 * * 5",
  "timezone": "America/New_York"
}
```

Comparing `schedule.upcoming_runs_at` with the times she intended also shows whether the expression and timezone are right.